A public library network wants staff in claude.ai to search its catalog server. Its engineer is looking for a mode switch in the Helm chart that says who supplies the TLS certificates.

For a Claude Enterprise MCP tunnel, the key inside the `certificates` block of `values.yaml` makes that choice. The starting file has `setupTokenSecret: tunnel-setup`, which selects the setup token option: the setup component creates the certificate authority (CA) and the server certificate, and adds the CA through the tunnel certificate API, which is in beta. To supply your own CA, swap the entire block for this one:

```yaml
certificates:
  caSecret: tunnel-ca
```

To supply your own server certificate, swap it for this one:

```yaml
certificates:
  serverCertSecret: tunnel-tls
```

With either own-certificate option, the new block replaces the old block in full, so the `setupTokenSecret` line goes away.